Claude Fable 5.2 has June 2026 as both its training data cutoff and its reliable knowledge cutoff, the date through which a model's knowledge is most extensive and reliable. Two lower-priced models reach later. Claude Opus 5.6 ($4 / $20 per million input / output tokens) and Claude Sonnet 5.6 ($2 / $10) each have a reliable knowledge cutoff of October 2026, while Claude Fable 5.2 costs $8 / $40.